**Anthropic Java SDK 2.54.0 and 2.53.0: Vertex base URL and union accessors**

Version 2.54.0 (2026-08-13) of the Anthropic Java SDK allowed the base URL to be overridden for Vertex. It also added a typed discriminator enum accessor on discriminated unions, which are union types whose variant is identified by a discriminator property. Version 2.53.0 (2026-08-07) had already added accessors for properties shared across the variants of a union.